An internal viewer at an esports league opens staff Claude chats without trouble. Its developer adds a panel for messages that were flagged, routes it through the same client with the same key, and every read in the new panel returns 404 with nothing but `Not found`.

The credential type is the first thing to change. In the Claude Compliance API, a bare `Not found` (type `not_found_error`) generally means that the request did not carry an accepted credential or that the path does not exist. Reading a flagged message takes an access token for flagged messages instead of an API key, so the key that serves the other panels is not what this read expects. The new panel should send that token. Other causes can also make every message read return 404, so failures may persist after the swap.